**`ActionResult` interface**

`ActionResult` is what an action handler returns in the Claude Agent SDK email-agent demo (TypeScript) to indicate the outcome of an execution. The `success` boolean and the human-readable `message` are required. `data` optionally carries structured data, `suggestedActions` optionally lists follow-up `ActionInstance` objects (templates filled in with parameters), and `refreshInbox` says whether to refresh the inbox after the action.

```typescript
export interface ActionResult {
  success: boolean;
  message: string;
  data?: Record<string, any>;
  suggestedActions?: ActionInstance[];
  refreshInbox?: boolean;
}
```